**Q: Does it matter which Azure region I pick when I set things up for Claude in Foundry, or can I just use the one I always use?**

It matters. For Claude in Microsoft Foundry, the Foundry resource (the container for your security and billing configuration) has to be in an Azure region where the Claude model you want is available, so check availability before reaching for your usual region. Then open the Foundry portal at ai.azure.com and either create a resource there or select one you already have in a suitable region. You can also create a Foundry project, which creates a resource for you. Write down the resource name, since it becomes part of your API endpoint.